**Q: Did ClassDojo worry about Claude making things up in teaching materials, say in math?**

Accuracy was a decisive factor in ClassDojo's choice of Claude, and math was singled out. Tom Pryor, ClassDojo's Head of Product, said in Anthropic's case study that the company prioritized consistency and accuracy: "We can't have hallucinations and factually wrong output—especially in areas like math, where precision is non-negotiable." His report of the outcome was that Claude generated materials aligned with teaching standards and produced accurate assessments that teachers could actually use. This is Pryor's account of ClassDojo's evaluation, in which accuracy sat beside tone and safety as the three selection criteria.